Cutting off a colleague's access to a shared Claude project (Team and Enterprise plans) requires removing them in the project's sharing settings. Putting the project in the archive will not accomplish this. The member list, each person's permission level and the project knowledge all survive archiving, and unarchiving brings them back unchanged.